**Q: I have far more reference material than I want filling up a single chat. Is there a better way to give it to Claude?**

Use a project. Projects in Claude rely on retrieval-augmented generation (RAG), which means that only the relevant content gets loaded into the context window, the space that holds what Claude is working with in a conversation. Because of that selective loading, Claude can work with larger amounts of information.

For example, if you keep a large set of reference material in a project and ask about one topic, RAG loads the content relevant to that question. On paid Claude plans, using projects well is one of the ways to maximize your available context, even though context is managed automatically for most conversations.